**Prefixed and Unprefixed: Two Groups of Tools in the Funnel Plugin for Claude**

Funnel, a marketing analytics plugin for Claude, lists 24 tools, and their names split them into two groups. Thirteen begin with `measurement_`. Eleven do not.

| Group | Count | Subjects that appear in the names |
|---|---|---|
| No `measurement_` prefix | 11 | workspaces, data, fields, guides, tools |
| `measurement_` prefix | 13 | accounts, performance, saturation, forecasts, media plans |

**The eleven without the prefix**

Three names refer to workspaces: `list_workspaces`, `load_workspace` and `get_workspace_context`. Six concern data and fields: `prepare_data`, `query_data`, `get_dimension_values`, `search_fields`, `mutate_fields` and `apply_field_mutation`. The last two are `list_guides` and `search_tools`. Two names in this group start with `search_`, one for fields and one for tools, and two start with `list_`, one for workspaces and one for guides.

**The thirteen with the prefix**

Four of the prefixed tools deal with accounts, performance and saturation:

- `measurement_list_accounts_and_partitions`
- `measurement_get_performance_report`
- `measurement_list_performance_channels_and_sources`
- `measurement_get_source_saturation_curve`

The other nine prefixed tools are named for forecasts (three) and media plans (six).

**How the naming differs**

An unprefixed name starts directly with a verb, as in `load_workspace` or `query_data`. A prefixed name puts `measurement_` first and the verb second, as in `measurement_get_performance_report`. The prefixed names also tend to be longer: `measurement_list_performance_channels_and_sources` names two kinds of object, while `prepare_data` names one.